`showNotificationPreviews` controls conversation previews in Claude Code's terminal desktop notifications, a feature that is rolling out gradually. After the rollout reaches you, `/config` includes a row called **Show previews in local notifications**. The key requires Claude Code v2.1.348 or later, and this entry in `~/.claude.json` switches previews off:

```json
{
  "showNotificationPreviews": false
}
```